What actually makes an agent do something in the Claude Managed Agents beta is an event. A `user.message` event, sent after creation or supplied through `initial_events`, drives the execution forward. Keeping track of how far that work has progressed is a separate role, handled by an object that behaves as a state machine and also keeps the conversation history. That object is the session.